**Testing that an async function fails, in a Claude Code mod**

Marta builds a chess game as a Claude Code mod, plugin code that hooks into Claude Code's events. Her own async helper, `loadBoard`, should refuse an empty string. She has been wrapping it in `try`/`catch`, setting a flag and checking the flag afterwards.

The test kit in `claude-code/testing` checks what a promise settles with directly. In a TypeScript test, `.resolves` or `.rejects` goes right after `expect(...)`, and the whole line needs `await`:

```typescript
const promise = loadBoard('')
await expect(promise).rejects.toThrow()
```

For a promise that should succeed, she puts `.resolves` in the same position and follows it with an assertion such as `toBe` or `toEqual`. A test file can import the mod's own files, so `loadBoard` is available to the test. She runs it with `claude plugin test`.